**Troubleshooting managed Claude Desktop settings on Windows**

**Per-group settings have no effect.** Check whether machine policy exists. Claude Desktop ignores user policy (the `HKCU` registry hive) when machine policy (`HKLM`) is present. To vary configuration per user group, deliver every profile through user policy and leave `HKLM\SOFTWARE\Policies\Claude` empty. Also open any exported `.reg` file that you deliver as user policy: its registry path must begin with `HKEY_CURRENT_USER`, not `HKEY_LOCAL_MACHINE`. Serving per-user configuration from a bootstrap server, a server that delivers configuration to the app, is the other supported approach.

**Unified Claude is on although the tab keys are false.** This is expected. Current versions of Claude Desktop have Unified Claude on by default, and that holds even for a profile with `chatTabEnabled`, `chatAdvancedFileAnalysisEnabled`, or `coworkTabEnabled` set to `false`.

**I exported a configuration, but my own app didn't change.** **Export** in the configuration window (**Developer → Configure Third-Party Inference…**) creates a deployment file in the format you choose and leaves your local settings untouched. To test on your machine, click **Apply Changes**, which saves the configuration to your Claude settings and relaunches the app.

**A newer setting is missing from my Group Policy template.** The central store may hold an earlier ADMX template, the file pair that lists Claude's settings for Group Policy. Existing profiles and Group Policy Objects built on it continue to work. A setting that only a new template lists becomes usable after you replace the old one: in a Group Policy central store, overwrite `Claude.admx` and `en-US\Claude.adml`.